**Isn't pulling the items labeled "recurring" in QuickBooks enough to capture fixed costs?**

It isn't, according to the gotchas file of the cash-flow-snapshot skill in Anthropic's Small Business plugin. The file marks that as the "Bad" approach because many small and medium businesses don't tag fixed costs consistently. Rent is its example: it may appear as a one-off vendor bill each month, with no recurring label, so a forecast built only from labeled line items would miss it. The skill instead has Claude look through accounts payable (AP) entries for bills that repeat month after month with the same vendor and a similar amount.